**The Console deployment form shows no memory store option when I pick my self-hosted environment. Can deployments not use memory there?**

They can, but not through that form. In Claude Managed Agents, a deployment that targets a self-hosted environment (one where tools run on your infrastructure) obeys the same resource rule as a session: `memory_store` is accepted, while `file` and `github_repository` resources are rejected. The Console's deployment form simply doesn't offer memory stores for these deployments. Attach the store through the API or an SDK instead. On the worker side, use the Python, TypeScript or Go `EnvironmentWorker`, since the `ant` CLI worker won't mount the store.